Most days, the PHP back office of a wedding-venue business has Claude answer enquiries in a warm, chatty tone. One afternoon the owner needs a single run with terse instructions to summarize a backlog, and the developer considers cloning the whole assistant for it.

A clone is unnecessary. In Claude Managed Agents, `model`, `system` and `tools` are set on the agent object, which in PHP is created with `$client->beta->agents->create()`. A session can override those settings by using the `agent_with_overrides` form of the `agent` parameter on `$client->beta->sessions->create`.

The override holds for that session only. The backlog run gets its terse `system` prompt, and later sessions that simply reference the agent use the settings stored on it. An override also does not replace the agent: the session still needs one that already exists.